**Q: What does the "before" code look like in the Code Modernization Playbook's integration example?**

Anthropic's playbook uses a short Bash script as the legacy side of its integration modernization sample. The script logs in to an FTP server, changes to `/inbound`, and downloads the partner CSV files with `mget`. A loop then runs the Perl script `process_shipment.pl` on each file sequentially and moves the file into `./processed/`. A comment in the code points out that the processing step has no error handling.

```bash
# Original FTP-based Integration
#!/bin/bash
# Partners upload CSV files to FTP every 4 hours
ftp -inv $FTP_SERVER << EOF
user $FTP_USER $FTP_PASS
cd /inbound
mget PARTNER_SHIPMENT_*.csv
bye
EOF

# Process each file sequentially
for file in PARTNER_SHIPMENT_*.csv; do
  ./process_shipment.pl $file  # No error handling
  mv $file ./processed/
done
```